**Q: Skills generated by data-context-extractor get named after the company, right? What does the description say?**

Yes. In the skill template of the data-context-extractor skill, part of the data plugin in Anthropic's anthropics/knowledge-work-plugins repository, the frontmatter (the metadata block at the top of the file) names the new skill after the company:

```markdown
name: [company]-data-analyst
```

The description begins "[COMPANY] data analysis skill." It then says the skill provides context for querying the company's warehouse type, including entity definitions, metric calculations and common query patterns. After that it states when to use the skill: three numbered primary use cases, `[PRIMARY_USE_CASE_1]` through `[PRIMARY_USE_CASE_3]`, "or any data questions requiring [COMPANY]-specific context."